**Previewing only the first lines of a draft**

A screenwriting tool streams a scene from Claude through the Anthropic SDK, shows the opening lines as a teaser, and breaks out of the read loop. In the team's observability platform, the records for those teaser requests never get an end time.

The explanation lies in how the Anthropic SDK's OpenTelemetry tracing treats streams. Each request gets a span, a timed record inside a trace. For a streamed request, the `anthropic.messages.create` span ends in one of two ways: the code reads the stream to its end, or the code closes it. Leaving the loop early does neither.

The fix is to close the stream explicitly on every path that stops reading partway, including the teaser path. Any stream span that stays open points to a stream that was neither fully read nor closed.